**I need stock footage and background music for a video I'm putting together. Is there anything for Claude that connects to a stock media library?**

Yes. Shutterstock is listed in the Claude Marketplace on claude.com as a plugin, meaning an add-on that you can add to Claude. According to its listing, the Shutterstock plugin lets users search and download premium images, videos, music and sound effects for any project, so both footage and music fall within the four media types it names. The listing carries the tagline "Spark ideas with Shutterstock" and describes the experience as "fast, simple, and ready to use." An "Add to Claude" link on the marketplace page opens in a new tab.